**Specification: a status screen for Managed Agents workflow runs**

This screen displays workflow runs in Claude Managed Agents (beta). A run is one execution of a program that an agent wrote to run many agents, each in its own session thread.

**Header.** The header is filled from `workflow_run.created`, the run's first event. Its fields are `type`, `id` (`sevt_…`), `workflow_run_id` (`wrun_…`), `name`, `description`, `phases`, and `processed_at`. Each entry in `phases` has an `id` (`wrph_…`), a `name`, and a `description`. A phase's `description` can be `null`, and the row then shows the name alone.

**Progress panel.** Phase events drive this panel. Threads are not nested under phases, because no event or field says which phase a thread works in.

**Thread table.** Rows are keyed by `session_thread_id`. The `agent_name` value is only a label, as threads of one run can share it. Row status needs just the primary stream, which also receives a run thread's `session.thread_created`, `session.thread_status_running`, `session.thread_status_idle`, and `session.thread_status_terminated` events. The server sends thread webhooks for these threads as for any child thread.

**Agent column.** This column reads the thread's `agent` field. It shows `id` and `version` for an agent listed in `predefined_agents` of `workflows` in the `multiagent` block. For an agent the workflow defined, `type` is `inline` and both values are absent, so the cell reads "inline".

**Transcript pane.** Selecting a row opens that thread's own stream, where its message events stay.

**Result badge.** The badge reads `result` from `workflow_run.status_ended`. An unrecognized `result.type` displays as "ended some other way". An unrecognized `error.type` displays as an error.